To tell a user which Team Chat channels they have, a Zoom Rivet chatbot handler can query through a second client. The Multi-Client Pattern example in the Zoom plugin's rivet-sdk skill makes this lookup with `teamchatClient`, an instance of `TeamChatClient`:

```javascript
teamchatClient.endpoints.chatChannels.listUsersChannels({ path: { userId: payload.userId } })
```

The handler then takes `result.data?.channels || []`, keeps each channel's `name` and builds a comma-separated string. That string is sent with `say`, and the word "none" stands in when no channels come back. All of this happens inside the chatbot's `channels` slash command.